While Claude Code is in the middle of a turn, for example reading several large files, the context forecast above the prompt stays as it was. New figures appear only after the turn has finished, giving one update for each turn. This is how the Token Weather mod from anthropics/claude-code-playground works, and its README names the per-turn cadence among the mod's limitations.